One application might use Claude Fable 5.2 both for an agent session that runs for hours and for a multistep research job, and the two may call for a different balance of reasoning depth, response time, and spend. Claude Platform puts all three under one control, whose level should be selected workload by workload. That control is the effort parameter, and `claude-fable-5-2` uses `high` on the Claude API when no level is given.